The listing for the Flint plugin in the Claude plugin marketplace gives advice on how to phrase requests to Flint's AI website builder. For best results, it says to describe goals and intent rather than technical specifics, and it claims that "Flint excels when given creative freedom." Users can also provide code examples or reference materials. When they have specific constraints, such as colors or layout preferences, they can state those too.